Pro, Max, and Ultra subscribers check their credit balance, the current month's spend, and their monthly spend limit in the **Usage credits** section of **Settings > Usage** on claude.ai, which also holds the control for turning usage credits on or off. Team and Enterprise members with billing access use **Organization settings > Usage** instead. From Claude Code, one command brings up whichever browser page fits your role: `/usage-credits`.